Running agreements, and no longer only reviewing them, is the role that one legal AI company hopes Claude will take on next. Anthropic's customer case study presents this as something the team wants when it looks ahead. The company is Spellbook, whose Claude-powered agents already draft contracts, flag risks, and write redlines (proposed edits) for lawyers working in Microsoft Word.